**Memory figures on a Claude for M365 usage event**

Memory figures are two values that the Claude for M365 Office add-in attaches to one usage event: the one sent when the browser cannot copy a conversation into storage. The first is the device's RAM as the browser rounds it, such as 8 GB. The second is the most memory the browser lets the add-in's scripts use, given in 1 GB bands from under 1 GB to 4 GB or more. Only Chromium-based browsers report them, including the WebView2 runtime that Office on Windows uses. Other browsers, including the one Office uses on Mac, leave both as unknown.